**Why a published connector's listing URL can't be changed**

A connector author who renames a published remote MCP server in the Claude directory might expect to update the listing's web address as well. That address stays fixed, because the value that determines it is permanent after publication. The display name can be edited, subject to re-review, while the field behind the address is locked in the developer portal dashboard. That field is the URL slug.